**Q: When Claude Fable 5.2 declines a request, can the API retry it on another model for me?**

Yes, on two platforms. Set `fallbacks: "default"` and declined requests are re-run on another model. The `fallbacks` parameter is in beta on the Claude API and on Claude Models on Google Cloud (Anthropic managed), and the request has to carry the `server-side-fallback-2026-07-01` beta header.

The alternative is to build the retry yourself. Detect `stop_reason: "refusal"` in the response from `claude-fable-5-2`, then send the request to a different model from your own code. If that model is Claude Opus 5, it can't read Claude Fable 5.2's thinking blocks, and the API drops them.